`CLAUDE_RUNNER_POOL_ID` is one of a few hook environment variables in Claude Code self-hosted environments that still carry the word `pool`. Self-hosted environments, in public beta on Team and Enterprise plans, run cloud sessions through a runner process on your infrastructure. The CLI flag and env var names for that runner use `environment` instead, as in `--environment-secret-file`:

```bash
claude self-hosted-runner --environment-secret-file /etc/claude/environment-secret --base-dir '<writable-dir>'
```